**OAuth client is registered with a different redirect path than the Inspector uses. Fix? Also, can my client ID be a URL?**

Both are handled in **Client settings**, in the header of the MCP Inspector web client, and both apply to every server.

For the redirect, go to **OAuth Redirect** and change **Callback path**, the path the authorization server sends the browser back to. The default is `/oauth/callback`, so you only change it when your client registration lists some other path. The full redirect URI that results appears beneath the field, so you can compare it with your registration.

For a URL as client ID, fill in **OAuth Client ID Metadata Document** (CIMD). The Inspector uses that URL as its client ID with authorization servers that support CIMD.